**Q: Which tools should I connect to Claude Cowork for engineering performance reviews, and do I need all of them?**

Connect GitHub and Slack, and treat Linear as optional. Each connector supplies a different kind of evidence about your reports:

- **GitHub** pulls each report's merged PRs, the reviews they gave, and the incidents they responded to over the period.
- **Slack** surfaces the threads where they led, unblocked a teammate, or drove a decision.
- **Linear** (optional) lists the projects and epics they shipped and the cycle outcomes they owned.

All three are set up in Claude Cowork under Customize → Connectors, and you control the permissions and access.